Take two AWS accounts that serve a company's customers with Claude on Amazon Bedrock. The first has zero data retention (ZDR) turned on, so opting in is skipped. The company checks customer eligibility, shifts all remaining traffic to an account without ZDR, and resumes at **Check the models and set the retention mode**. The second has no ZDR but was linked earlier in Anthropic's Verification Portal. That link doesn't change its starting point, which is **Request access in AWS**.